**`usage.active_seconds` and `stats.active_seconds`**

`usage.active_seconds` and `stats.active_seconds` are two different active-time measures on a Claude Managed Agents session. The first is the time during which at least one thread was running, with overlap between concurrent threads counted once. The second adds up the time of each thread. If two threads run together for the same 10 seconds, `usage.active_seconds` counts 10 and `stats.active_seconds` counts 20.